**Q: I need to give `ant` a workspace for Claude Models on Google Cloud (Anthropic managed). `--workspace-id` is the flag for that, isn't it?**

Not on this platform. Both `--workspace-id` and the `ANTHROPIC_WORKSPACE_ID` variable make the `ant` CLI send a header that this Anthropic-operated Google Cloud service refuses. Leave the flag out and unset the variable.

The Anthropic workspace ID, which starts with `wrkspc_`, travels in the URL here. Supply it through the Google Cloud versions of those settings, with `ant` 1.43.0 or later:

```bash
unset ANTHROPIC_WORKSPACE_ID
export ANTHROPIC_GOOGLE_CLOUD_WORKSPACE_ID=wrkspc_...
```

The equivalent flag is `--google-cloud-workspace-id`. The names are close, so check scripts and shell profiles for the shorter forms.